**Why a saved copy of the Owner's token is the wrong approach**

Grace, an IT administrator at a biotech lab, is scripting the creation and removal of test environments for Claude Code. Her first idea is to copy her token once into the pipeline's secret store and forget about it.

The API calls that create and delete self-hosted environments (public beta on Team and Enterprise plans) take an admin token, `$ADMIN_TOKEN`. It is a claude.ai OAuth access token for an account that holds an Owner role. Grace mints it by running `claude auth login` with that account, then reading the current access token from where Claude Code stored it: the macOS keychain, or `~/.claude/.credentials.json` on Linux, Windows and Macs whose Keychain can't be written.

She shouldn't store a copy. The CLI rotates the access token, and the 30-day cap on the refresh grant applies, so her script reads the token fresh on each run.